**Retry, shorten, stop or continue: recovering without running tools**

A client using `eager_input_streaming` on the Claude API, which sends tool input unbuffered and unvalidated, has four possible moves when a response ends on something besides `tool_use`, and none of them executes a tool. Raising the output limit and retrying answers a `stop_reason` of `max_tokens`. Trimming the conversation answers `model_context_window_exceeded`. Stopping is correct for two values, `refusal` and `schema_enforcement_failed`. Carrying on with the turn is what `pause_turn` calls for.